**Q: I just installed the corporate-legal plugin and ran its setup. What's the very first thing I should see?**

A short preamble. The cold-start-interview skill in the corporate-legal plugin, part of Anthropic's claude-for-legal GitHub repository, tells Claude to show 3-4 short lines before asking anything else. Those lines say the plugin is for people who support M&A deals, board and corporate governance, public company compliance and entity management. Anyone outside those areas is pointed to `/legal-builder-hub:related-skills-surfacer`. The preamble then describes a 2-minute setup and a 15-minute setup and asks "Quick or full?" Claude is instructed to wait for your pick before it shows anything further.